**Q: Weekly report from `/performance-report`. What's in it?**

The weekly marketing report template in the performance-report skill of Anthropic's marketing plugin (repository anthropics/knowledge-work-plugins) has four parts, kept short so a team can scan it at a standup:

- The top 3 metrics, each shown with its week-over-week change.
- What worked this week, in 1-2 bullet points backed by data.
- What needs attention, also in 1-2 bullet points with data.
- This week's priorities, listed as 3-5 action items.

Both the wins and the concerns are expected to carry data, and the priorities list is the part that names the actions for the week.